**Q: I ran the EFS match on two customers who both have contracts with us. One was on Anthropic's list, one wasn't. What happens next for each?**

Since both have a direct agreement with you, the match against the Enterprise Frontier Safeguards (EFS) eligibility list decides the next move.

The customer on the list is eligible. You can mark their user profile as eligible, and they have nothing to complete with Anthropic themselves. The mark still goes to Anthropic for approval.

For the customer who isn't on the list, ask your Anthropic account team. Treat them as a customer without EFS for as long as Anthropic hasn't approved them.